Using a different prompt for the very first context window is a technique for Claude tasks that span multiple context windows. The opening window is devoted to setting up a framework, which means writing tests and creating setup scripts. Future windows receive another prompt, one that has Claude iterate on a todo-list. The technique is part of Anthropic's prompting guidance for current Claude models, including Claude 4.6 and later models and Claude Haiku 4.5.